# Troubleshooting `GET /v1/organizations/rate_limits`

This entry covers surprises when listing an organization's Messages API rate limits with the Claude API endpoint `GET /v1/organizations/rate_limits` (beta organization API).

**The request returns 404 when `model` is set.**
The `model` filter selects the single entry containing the named model. A 404 means that the model was not found or that it has no rate limits for this organization. Using an alias is not in itself the cause, because the parameter takes aliases as well as full model names. List the entries without the filter and look through their `models` arrays.

**`models` is `null` on some entries.**
That is expected whenever `group.type` is not `"model_group"`. Handle the null before iterating over the field.

**Two organizations show different `models` arrays.**
Each array names the models and aliases that the entry's limits apply to, restricted to the models the organization can access. Organizations with different access get different lists.

**Some groups are missing from the output.**
Check whether the request sets `limit`, which caps the number of items per page. If the cap truncated the result, `next_page` holds an opaque cursor. Send that cursor back as the `page` query parameter, and repeat until `next_page` is `null`, which means that no entries remain beyond the response.

**`next_page` is always `null`.**
Leaving out `limit` returns every remaining matching entry in one page, so there is nothing further to fetch.

**Unsure which `limit` values are valid.**
The minimum is `1` and the maximum is `1000`.